# Memo to the mobile backend team: exposing our train timetable to Claude in Java

We already have a `TimetableService`, and we want Claude to query it. The Claude Java SDK's tool runner (in beta) executes a tool whenever Claude calls it, and each tool is a `BetaRunnableTool`: an input class plus a function.

```java
@JsonClassDescription("Find the next train between two stations")
static class NextTrain {
    @JsonPropertyDescription("Departure station")
    public String origin;

    @JsonPropertyDescription("Arrival station")
    public String destination;
}

// timetable is our existing TimetableService; next() returns a String.
BetaRunnableTool nextTrain = BetaRunnableTool.of(
    NextTrain.class,
    input -> BetaToolResultBlockParam.Content.ofString(
        timetable.next(input.origin, input.destination)));
```

**The class name is the tool name.** The SDK snake-cases it, so `NextTrain` is offered to Claude as `next_train`, and renaming the class renames the tool. The JSON schema and the parsing of Claude's input come from the same class, and the SDK marks the tool `strict: true`, which enables strict tool use.

**Wording belongs in annotations.** The tool's description goes in `@JsonClassDescription` on the class. Each public field carries a `@JsonPropertyDescription` for its parameter. Both annotations come from `com.fasterxml.jackson.annotation`.

**The service is reachable from the function.** Because the function is a lambda, it can use `timetable` or any other object that the application holds.

**Mind the return type.** The function returns a `BetaToolResultBlockParam.Content`, and `ofString()` wraps text in one. Colleagues working in other languages will see different names: C# returns `BetaToolResultBlockParamContent` through `Task.FromResult`, and Go returns `anthropic.BetaToolResultBlockParamContentUnion` together with an `error`. If `next()` later produces structured data, encode it as a string before wrapping it.

Should we need a person to approve calls, custom logging or conditional execution, a manual loop is the right choice in place of the tool runner.